**I have a workspace ID for Claude Platform on AWS. Where does it go in a C# project, and can I keep it out of the code?**

You can keep it in the environment: set the `ANTHROPIC_AWS_WORKSPACE_ID` environment variable. The in-code alternative is to set `WorkspaceId` on the client. That client is `AnthropicAwsClient`, and it comes from `Anthropic.Aws`, the NuGet package through which the Anthropic C# SDK supports Claude Platform on AWS. This support is available in beta. Take care with the package name, since `Anthropic.Bedrock` is a different package that serves Amazon Bedrock and has its own clients.